**`user.message` and `user.interrupt` from the keyboard**

`user.message` and `user.interrupt` are the events behind two keys in the terminal view of `ant beta:sessions connect`, a command of `ant` CLI 1.32.0 and later. Pressing Enter submits whatever you have typed to the Claude Managed Agents session as a `user.message`. Pressing Esc while the agent is running interrupts it with a `user.interrupt`. Since Enter sends, a line break inside your text takes Alt+Enter or Ctrl+J.